If your Go project uses the Google-managed version of Claude Models on Google Cloud, have a region and a project ID ready. With a credentials value in hand as well, pass all three to `vertex.WithCredentials`. The alternative, `vertex.WithGoogleAuth`, needs no credentials argument. The Anthropic Go SDK keeps both in the package at `github.com/anthropics/anthropic-sdk-go/v2/vertex`.

```go
vertex.WithGoogleAuth(ctx, region, projectID)
vertex.WithCredentials(ctx, region, projectID, creds)
```